A platform engineer at a logistics company is writing a small internal tool and wants to know, before designing its menu, which actions she can take on the token issuers attached to her Claude API organization. The answer is the set of Federation Issuers endpoints, part of workload identity federation (WIF). They share the base path `/v1/organizations/federation_issuers` and cover five operations: create, list, get, update and archive.

```
POST /v1/organizations/federation_issuers
GET  /v1/organizations/federation_issuers
GET  /v1/organizations/federation_issuers/{federation_issuer_id}
POST /v1/organizations/federation_issuers/{federation_issuer_id}
POST /v1/organizations/federation_issuers/{federation_issuer_id}/archive
```

In order, those lines create, list, get, update and archive. Her tool therefore needs five menu items. Each call must carry an OAuth access token with the `org:admin` scope, since Admin API keys are not accepted on these endpoints.